**Q: "12-month cap": twelve months of what?**

That is the cap base question, and the saas-msa-review skill in Anthropic's claude-for-legal repository lists five possible meanings in a SaaS agreement: fees paid in the 12 months preceding the claim, fees payable in the current 12-month period, fees over the last 12 months of usage, fees under the current order form, or total fees ever paid. According to the skill, these can differ by an order of magnitude. It tells Claude to quote the cap base verbatim, and when the wording is unclear, to flag it in this form: "Cap base is ambiguous — `[the quoted language]` — could mean [X] or [Y]. Confirm before signing."